"Fix the Application" is the strategy that the Parameter Fixation Strategy reference in Anthropic's bio-research plugin suggests for a scientist with a specific translational goal. The practical aim stays constant while the system and tool may change. According to the reference, this enables trying multiple approaches and testing in different models. Its example statement is: "I want to treat disease X; I'm open to any validated approach".